At a smart-thermostat startup, an agent has just summarized a hardware test run, and the engineers are copying its findings into Linear by hand. The developer wants the same conversation to reach Linear directly.

Claude Managed Agents can include an MCP server, an external server that supplies tools, in an existing `idle` session through `sessions.update()`. It takes two entries with matching names: an `mcp_toolset` in `tools` and the server in `mcp_servers`. In the Python SDK:

```python
client.beta.sessions.update(
    session.id,
    agent={
        "tools": [
            {
                "type": "agent_toolset_20260401",
                "default_config": {"permission_policy": {"type": "auto"}},
                "configs": [
                    {"name": "web_fetch", "enabled": False},
                    {"name": "web_search", "enabled": False},
                ],
            },
            {"type": "mcp_toolset", "mcp_server_name": "linear"},
        ],
        "mcp_servers": [{"type": "url", "name": "linear", "url": "https://mcp.linear.app/sse"}],
    },
)
```

Both arrays are full replacements, so they must list everything else the session should keep, which is why the toolset entry appears with its settings. Vaults, which hold MCP credentials, cannot be added in this call, because `vault_ids` is accepted only at session creation.